**Sending two values for one header in v1**

When a request needs two values under one header name, join them with a comma and send them as one value in version 1 of the Anthropic Python SDK. The older trick of writing the name with different capitalisation to get two header lines worked in `0.x` but has stopped working, because v1 matches header names case-insensitively when it merges headers.

```python
# 0.x: two header lines
client = Anthropic(default_headers={"X-Example": "a"})
client.messages.create(..., extra_headers={"x-example": "b"})

# v1: one comma-joined value
client.messages.create(..., extra_headers={"X-Example": "a,b"})
```